Returning tool output to a sampled model in MCP (Model Context Protocol) takes another `sampling/createMessage` request from server to client, a method deprecated by SEP-2577 from version 2026-07-28. The conversation is replayed in order: the first user message, the `assistant` turn containing `tool_use` blocks, and a `user` turn containing `tool_result` blocks. In the specification's example, single messages hold multiple calls and multiple results, and `tools` is sent again, which requires the client's `ClientCapabilities.sampling.tools` declaration. Each result names its call by copying the call's `id` into `toolUseId`.

```json
{"type": "tool_use", "id": "call_abc123", "name": "get_weather", "input": {"city": "Paris"}}
```

```json
{"type": "tool_result", "toolUseId": "call_abc123", "content": [{"type": "text", "text": "Weather in Paris: 18°C, partly cloudy"}]}
```